**`shared/contracts/consolidated-dataset.md` in Claude for Manufacturing**

The file `shared/contracts/consolidated-dataset.md` fixes the tabs, columns and required fields of the dataset that the `data-consolidate` skill produces. Its schema is the stable interface of the Claude for Manufacturing plugin, and `custom-connector` maps new systems onto it. Because of that role, the schema changes deliberately and with a version bump, never incidentally.